The operations log of a brewery's batch-report agent is full of huge struct dumps, because the Go developer printed whole events with `%+v`. She wants one short, readable entry for each thing that happens.

Once `AsAny()` has turned a Claude Managed Agents stream event into its concrete Go SDK type, each type has a field worth reading. An agent message holds `event.Content`, a list of blocks whose words are in `block.Text`. A tool use event names the tool in `event.Name`. A session idle event gives its reason in `event.StopReason.Type`, and a session error event describes the problem in `event.Error.Message`.

```go
switch event := current.AsAny().(type) {
case anthropic.BetaManagedAgentsAgentMessageEvent:
    for _, block := range event.Content {
        fmt.Print(block.Text)
    }
case anthropic.BetaManagedAgentsAgentToolUseEvent:
    fmt.Println("tool:", event.Name)
case anthropic.BetaManagedAgentsSessionStatusIdleEvent:
    fmt.Println("idle:", event.StopReason.Type)
case anthropic.BetaManagedAgentsSessionErrorEvent:
    fmt.Println("error:", event.Error.Message)
}
```

An idle reason of `"requires_action"` means that the session awaits the client, and an error can leave work open. Streaming continues in both cases.